US-only inference costs 1.1x the standard price on Claude Platform on AWS when the model is Claude 4.6 or later. A request that keeps the global default is billed at standard pricing, with no geography multiplier. The setting that controls this is `inference_geo`: the default is `inference_geo: "global"`, and the value that triggers the multiplier is shown here.

```
inference_geo: "us"
```